The Claude desktop app offers three ways to work with Claude: Chat, Claude Cowork and Claude Code. Chat suits quick exchanges, Cowork suits finished deliverables built from files and systems, and Code suits writing, testing or shipping software. Anthropic's deployment guide states that the three share the same Claude underneath and that what changes is the workspace around it.